**Let organizations manage their own seat tiers** is an Admin Console setting in Claude for Government, on by default. It lets organization owners create and edit self-managed seat tiers on the Tiers page, in addition to the Anthropic-managed ones. When it is off, the **Reset usage limits** action on the Users page is also unavailable. Only tenant administrators can change the setting, and organization owners see it as read-only.